`user.bucket` is an attribute in the telemetry that the Claude for M365 add-in sends to a custom OpenTelemetry collector. It is a whole number from 0 to 29, computed by the add-in from a SHA-256 hash of the user's email, and it supports approximate counts of users. The same email address always gives the same number, different users can share a number, and the email cannot be worked out from it. It is sent with a Claude account, Claude for Government, or Enterprise Admin Console sign-in.